**The merger-model skill: purpose and structure**

The investment-banking plugin in Anthropic's GitHub repository anthropics/financial-services includes a skill named merger-model, which builds accretion/dilution analysis for M&A (mergers and acquisitions) transactions. A deal is accretive when the combined company's earnings per share (EPS) exceed the acquirer's standalone EPS, and dilutive when they fall below it. The skill models the pro forma EPS impact, synergy sensitivities and purchase price allocation. Its intended uses are evaluating a potential acquisition, preparing merger consequences analysis for a pitch, and advising on deal terms.

Six phrases trigger the skill: "merger model", "accretion dilution", "M&A model", "pro forma EPS", "merger consequences" and "deal impact analysis". The plugin also offers the command `/merger-model [deal]`, described as accretion/dilution M&A analysis.

Once active, the skill takes Claude through seven steps in order:

1. Gather inputs
2. Purchase price analysis
3. Sources and uses
4. Pro forma EPS (accretion/dilution)
5. Sensitivity analysis
6. Breakeven synergies
7. Output

The last step produces two deliverables. One is an Excel workbook holding an assumptions tab, sources and uses, a pro forma income statement, an accretion/dilution summary, sensitivity tables and a breakeven analysis. The other is a one-page merger consequences summary written for a pitch book.